A data team runs an agent that builds sales forecasts. It keeps long-running processes alive and writes intermediate results to `/tmp`. The lead wants to halt it over the weekend and assumes that everything will pick up on Monday where it left off.

That assumption is wrong for a pause on a self-hosted Claude Managed Agents server. Pausing ends the sandboxes of the agent's sessions, and idle sessions lose theirs too. It also ends the sandboxes of coordinators' sessions in which this agent is running a command, so a coordinator using it as a subagent can be affected.

Unpausing does not restore what those sandboxes held. Processes are gone, logs are gone, and so are files that were stored outside a `/workspace` volume. The results in `/tmp` fall in that group, so the lead should weigh that loss before sending the pause.